One of the streaming tests fails after a maintainer's change, although every value he spot-checks looks right; the assembled message simply has one more list item than expected. The Anthropic SDK accumulator fixtures, kept in `fixtures/` of anthropics/anthropic-sdk-php, explain the failure. Their tests assert that the expected message in `<case>.json` is a deep subset of the message accumulated from a captured stream, and the rule depends on the kind of expected value.

For an expected object, every key must be present in the actual value and match recursively. For an expected array, the actual one must have the same length and match element-wise. For an expected scalar, the actual value must be equal. His extra item breaks the array rule, so he compares lengths first and then each position.